Who handles repairs and utilities? Did the landlord consent, and what notice is required? Are furniture or parking addressed, and is further subletting restricted? Questions like these about a sublease map onto categories that Claude can be directed to extract: responsibilities, consent and notices, and special provisions. The address and permitted use of the space belong under property details. Adding parties involved, along with term and rent, completes the six example categories for a sublease summary.